The Compliance API setting for a Claude Enterprise organization linked to a parent organization is controlled by the parent. The parent's Primary Owner enables the API, which pulls activity feed events, chat data, and file content, and that setting applies to every linked organization. If the parent is enrolled in Centralized Management, a parent Owner turns it on at admin.claude.com > API keys.